A reliability technician receives a breakdown write-up that mentions nine maintenance records for a machine, and he wants to see how they were counted. In the Claude for Manufacturing plugin, from Anthropic's `claude-plugins-official` repository, the shared file `computed-figures.md` requires every skill run that reports a number to emit a "figures block." Code produces the block, it comes before the prose that uses it, and it has one row per figure under four columns. A row from the file's example:

| Figure | Value | Computed from | Filter or query |
|---|---|---|---|
| Maintenance records, HAAS-VF4-02 | 9 | maintenance export | `asset_id == "HAAS-VF4-02"` |

From that row the technician learns what was counted, the result, the data it came from and the filter applied. The block is a required part of the output, so the check on the numbers is visible to him.